Marta runs a small event-planning firm and keeps her vendors, venues and deadlines in Airtable. She wants to know whether Claude could help her set up new databases there, handle individual entries, and give her staff something to look at together, or whether it would only cover one of those jobs.

The Airtable plugin, listed in the Claude plugin marketplace on claude.com, addresses all three. Its listing says the plugin "makes Claude fluent in Airtable" and names the areas covered: creating bases and schema, working with records, and sharing UI for collaboration. For Marta, the first area matches setting up and structuring a new database, the second matches her vendor and venue entries, and the third matches the shared screens for her team. The listing is at https://claude.com/marketplace/plugins/airtable.